**Questions from returning users of the `regulatory-legal` plugin**

These answers concern `cold-start-interview`, the setup skill of the `regulatory-legal` plugin in anthropics/claude-for-legal. Its config file is `~/.claude/plugins/config/claude-for-legal/regulatory-legal/CLAUDE.md`.

**I stopped partway through setup. Must I begin again?**
No. If the config file contains `<!-- SETUP PAUSED AT: -->`, the skill tells Claude to offer to resume from that section. If the file has `[PLACEHOLDER]` markers without the pause comment, the template was never completed, and Claude offers either a fresh start or a resume from where the placeholders begin.

**Will running it again repeat the interview?**
A populated file counts as already configured, so setup is skipped unless `--redo` is passed. A missing file starts the interview.

**My configuration lives under the cache directory. Is it lost?**
The skill migrates it. When a populated CLAUDE.md with no `[PLACEHOLDER]` markers exists at `~/.claude/plugins/cache/claude-for-legal/regulatory-legal/*/CLAUDE.md` and not at the config path, Claude is to copy it over and say what was migrated.

**Can I refresh only the connector status?**
Yes. `--check-integrations` skips the interview, repeats just the `What's connected?` check from Part 0 (role and integrations), and rewrites the `## Available integrations` table in the config file.

**I already set up another claude-for-legal plugin. Which questions come back?**
Items in the shared company profile are not re-asked if that profile exists: practice setting, company name, industry, what the company sells, size, jurisdictions, regulators, risk appetite and escalation names. Plugin-specific matters, such as playbook positions, review framework, house style and supervision model, remain per-plugin.